Events of special interest, in Anthropic's clinical-trial-protocol skill, are intervention-specific events that need special monitoring. For drugs and biologics the list has five groups: infusion reactions (hypersensitivity, cytokine release syndrome); immune-related adverse events for immunotherapy (pneumonitis, colitis, hepatitis, endocrinopathies, dermatitis, neuropathies); organ-specific toxicities (cardiotoxicity, nephrotoxicity, hepatotoxicity, neurotoxicity); hypersensitivity reactions such as anaphylaxis and severe allergic reactions; and tumor lysis syndrome, which applies to oncology interventions.